**Risk levels in Claude content moderation**

Risk-level moderation asks Claude, through the Claude API, to grade each piece of user-generated content rather than give a yes-or-no verdict. Anthropic's example scale runs 0 (no risk), 1 (low), 2 (medium) and 3 (high). The grade makes moderation flexible because a larger system can act on it in more than one way: filtering content automatically, or flagging comments for a human reviewer. One possible policy blocks high-risk queries outright and sends users who accumulate many medium-risk queries to human review.